Which region wins when two places disagree during an Amazon S3 storage setup for Enterprise Frontier Safeguards (beta)? The one you supplied yourself in the Claude Console. All the resources for customer-owned storage, the feature that keeps a workspace's Sealed Safety Data in a bucket in your own cloud account, are created there, even when the header of the setup file names a different region. The value to follow is the region entered in the **Connect storage** dialog.